**Changing the defaults of a prompt hook**

With nothing optional configured, a Claude Code prompt hook (`type: "prompt"`) is evaluated by the model Claude Code uses for background functionality and has 30 seconds to finish. Picking a different evaluator is the job of the `model` field, and a different number of seconds goes in `timeout`. A third setting matters when the evaluator answers `ok: false` and you want Claude to receive the reason and carry on rather than have the turn end. That is `continueOnBlock: true`, which is `false` unless set and takes effect only on certain events.